**Python: print the manifest version of a plugin's most recent upload**

*Claude Enterprise, Anthropic Python SDK. One plugin ID in hand. Shortest way?*

Call the Plugins API's `versions.retrieve` method. The version comes first as the positional argument, and the plugin goes in the `plugin_id` keyword:

```python
client = anthropic.Anthropic()

version = client.organization.plugins.versions.retrieve(
    "latest",
    plugin_id="plugin_01Hq3vX8kZcN2mB7pR4tY9wL",
)

print(f"id: {version.id}")
print(f"manifest_version: {version.manifest_version}")
```

Passing `"latest"` gives you the version that the plugin's `latest_version_id` identifies when the request is made. To look at a specific version, put its `pluginver_` ID in that first position instead. The returned object exposes fields such as `id` and `manifest_version`. This needs an Enterprise Admin API key with the `read:plugins` scope, and the Plugins API is available to Claude Enterprise organizations only.